Last month a developer at a sports statistics site ran trial jobs in which an agent handed old match reports to dozens of helper agents. Today he finds the records of those trials still there. He had assumed that they would clear themselves when the jobs ended.

That is the expected behavior of Claude Managed Agents, the beta API behind his jobs (beta header `managed-agents-2026-04-01`). His agent used dynamic workflows, the feature that lets an agent write a program to run many agents and combine what they return, and those agents worked inside a session. Sessions are stateful resources: their transcripts persist until you delete them. Managed Agents, dynamic workflows included, is not eligible for zero data retention (ZDR), except for self-hosted Managed Agents under Legacy ZDR.

Removing the trial transcripts is his job, so he adds a deletion step to his test routine.